**Does adding `include_unset=true` let me separate people with withheld instructions from people who never wrote any?**

It does not. On the Compliance API user preferences endpoint (beta, Claude Enterprise organizations only), the two groups look identical. By default, members with withheld instructions are left out, just like members who set nothing. With `include_unset=true`, they are listed with `null` for both `conversation_preferences` and `cowork_global_instructions`, again matching someone with no instructions.

Withholding follows from starting fresh in a domain claim, missing its deadline, or starting a move of personal account data into an organization before September 1, 2026 (UTC). It persists even if the member saves new instructions later. Neither an absent member nor a `null` value proves that the member has no instructions.